**The reviewer can't find the HTML pages our Claude app generated.** I sent her the `report.html` from `/claude-api build-eval` and assumed output files show up automatically. Don't they?

Not without a step from whoever prepares the report. Artifacts such as input PDFs or images, generated HTML, SVG or plots, and files the model wrote render in the full viewer's Transcripts tab when the `attachments` slots are filled. With the lite report, the artifact paths have to be given separately, so name them in the message that hands over the report. Sort this out before asking her to approve the grading method, because she can't sign off on grades without having read the raw material they were based on.